A web page that is already online may need revising or removing. For pages published through one Claude marketplace plugin, the listing describes both actions in a single sentence: "Update it at the same address or take it down later." The plugin in question is Build Once AI Pages, which puts an HTML page or a small static site online at its own address.